A passage-planning assistant for sailors sometimes seems to lose track of its earlier route analysis. Its developer's monitoring script reads a diagnostic response header from the Claude API and marks a turn healthy whenever that header is missing.

That inference is unsafe. Under Claude's preserved thinking, a replayed `thinking` block can be dropped when it fails a check, and the diagnosis header that sometimes accompanies a drop is unpublished and best-effort. A drop with no header is still a drop, so a header-only script misses every case where the header did not arrive.

The contract is `input_transformations` in the response body, and the script should read drops from there. The field appears only when the request carries the beta:

```
anthropic-beta: thinking-binding-controls-2026-08-01
```

Without that beta, drops are silent, which is no evidence of a clean history.